Suppose an agent in a Claude Managed Agents (beta) session requests a custom tool and gets back a tool result saying the call was denied. On the application's side, the correct handling of that call is to skip it, so the tool's code never executes. Custom tools run in the application, which means the skip has to happen there. The signal to watch for is `evaluated_permission` (`evaluatedPermission` in Java and PHP, `EvaluatedPermission` in C# and Go) holding the value `deny`.